OWBPA is the federal law that the `termination-review` skill in Anthropic's employment-legal plugin flags for releases involving older workers. As the skill explains it, when the employee is 40 or over, OWBPA imposes specific requirements affecting the consideration period, the revocation period and required advisements. For group terminations it also affects required decisional-unit disclosures. The skill raises these requirements in Step 4, its severance and release step.